**Pressing Escape doesn't stop Claude Code in my IntelliJ terminal. Is interrupting not supported there?**

Interrupting is supported, and the fix is a change in the IDE's terminal settings, where Escape can be assigned to moving focus to the editor. To let ESC interrupt Claude Code operations in a JetBrains terminal:

1. Open **Settings → Tools → Terminal**.
2. Make one of these two changes:
   - Uncheck "Move focus to the editor with Escape".
   - Click "Configure terminal keybindings" and delete the "Switch focus to Editor" shortcut.
3. Apply the changes.

Either option in step 2 is sufficient, so there's no need to do both. These controls are on the **Terminal** page rather than the **Claude Code [Beta]** plugin page. Afterwards, the ESC key interrupts Claude Code properly in IntelliJ IDEA and other JetBrains IDEs.